Halfway through an afternoon of fixing a data pipeline, Wen has no idea how many tokens the session has consumed or what is filling the conversation. So far the method has been to guess from how far the terminal scrolls back.

Claude Code has a tool for each question. Running `/usage` shows current token usage, with the session's figures under the **Session** heading. That block shows API token usage and is intended for API users; on Pro, Max and Ultra, its `Estimated cost` figure is not the bill. Someone who prefers not to keep running a command can configure the status line to display token usage continuously.

For the second question, Wen runs `/context`, which shows what is consuming space in the context. This matters because token costs in Claude Code scale with context size.